**Q: Since Claude pushes commits from the workflow, is there any chance the Google login ends up in one of them? We use Claude Code GitHub Actions with Agent Platform.**

There is a file to guard against. In the Claude Code GitHub Actions workflow for Google Cloud's Agent Platform, the `google-github-actions/auth` step writes a credentials file into the checkout, which is the copy of your repository that the job works in. To keep that file out of commits, add this pattern to `.gitignore`:

```
gha-creds-*.json
```

The pattern has to be in the `.gitignore` file on each branch that Claude commits to, so adding it on one branch alone doesn't cover the others.